Pre-registered confirm runs supply the headline number of a Claude cost-reduction search. They are needed because the split whose score picks each round's winner is a selection set, and it remains one even when it carries the name "test". It is not a holdout. Some shrinkage from train to holdout is expected, so a confirmed result that falls below the selection scores is a normal outcome.